**Q: I've drawn a participant on my Zoom immersive canvas and want to slide them to the right. I assume there's an update call that changes the coordinates in place?**

There is none. The Zoom Apps SDK Layers API has no in-place update for drawn elements. To move, resize or adjust something already drawn, the app must clear it first and then redraw it with the new values. For a participant, that means calling `clearParticipant` with their `participantUUID` (the meeting-specific participant identifier) and then `drawParticipant` with the new position and size. The Layers API reference in the partner-built Zoom plugin for Claude puts the rule as "always clear + redraw."

```javascript
await zoomSdk.clearParticipant({ participantUUID: uuid });
await zoomSdk.drawParticipant({ participantUUID: uuid, x: 100, y: 200, width: 640, height: 480, zIndex: 1 });
```